**Which ID to send when fetching a project's details**

An identifier such as `claude_proj_abc123`, taken as the projects list endpoint of the Claude Compliance API returns it, is what tells the "Get project details" endpoint which project to describe. The string goes into the URL as the last path segment, after `/v1/compliance/apps/projects/`. In the route `GET /v1/compliance/apps/projects/{project_id}`, that segment is the path parameter named `project_id`.